The idle check on a Docker Compose deployment of self-hosted Claude Managed Agents runs hourly or at a restart. The first such check after an agent is unpaused can delete any `/workspace` volume, the storage for a session's files, that is past the idle limit. That limit comes from `CMA_SANDBOX_WORKSPACE_KEEP` in `.env` and defaults to 7 days.